The `data` list returned by `/v1/organizations/workspaces/{workspace_id}/rate_limits` in Claude's Rate Limits API (Admin API) grows when the request carries `include_inherited=true`. It then holds one entry per rate limit group that meets two conditions: the group applies to the workspace, and it has an organization-level value. Whether the workspace overrides anything on the group doesn't matter. For a model group, which is a set of models sharing the same limits, "applies" means that the workspace can access at least one of the group's models.